**One shared Anthropic client, many chats: tagging each traced request**

*Our TypeScript server keeps a single Anthropic client for every user. Must I build a new client per chat so that OpenTelemetry tracing knows which conversation a request belongs to?*

Keep the shared client. The Anthropic TypeScript SDK accepts OpenTelemetry settings for an individual call, and a conversation ID is set that way. `client.messages.create` takes the request body first and the request options second. Put `openTelemetry` in that second object, apart from `model`, `max_tokens` and `messages`:

```typescript
const message = await client.messages.create(
  { model: "claude-opus-5-6", max_tokens: 1024, messages: [{ role: "user", content: "Hello, Claude" }] },
  { openTelemetry: { conversationId: "conv_42" } },
);
```

Here `conv_42` applies to this one call. A request for another chat passes its own `conversationId` in the same position.